A general counsel and an HR director at the same firm wonder how soon AI agents will reshape their departments compared with others. The 2026 State of AI Agents Report on claude.com asked respondents where they expected agents to have the biggest impact at their organization over the next 12 months. The functions chosen less often were finance and accounting (41%), HR and recruiting (39%), education and training (36%) and legal and compliance (20%).

Legal and compliance ranked last of the eight areas, far behind software development at 57%. HR and recruiting fell in the lower half, though 39% still expected a major impact there. The figures measure what respondents expected for the coming year, so they tell both leaders how peers ranked priorities.